A freight broker's tool uses Claude to pull pickup dates, weights and lanes out of shippers' emails. The team has decided to run it on a different model, and a trial swap scored lower on their extraction tests than the current setup does. Their plan so far is to tweak prompts by feel.

Model migration is one of the standard goals of an eval hill-climb, the loop in `/claude-api hillclimb` that runs a fixed eval, reads failures, makes a change and runs again. When the workflow asks what to optimize, the team chooses to move to the other model and recover the headline metric on it. Here the headline metric is extraction accuracy, the eval's main quality score. That choice sets what each round's analysis targets and what the stopping condition refers to. The goal is recorded in `_state.json` so that a resumed session keeps it.